Oluwaseun built an activity feed for a newsroom's research agents on Amazon Bedrock. Yesterday it flagged some saved memory as recently changed, although all that happened was a colleague retiring it.

The timestamps from List Memory Stores (Amazon Bedrock), a beta endpoint of the Claude API, explain the alert. For each memory store (a named Managed Agents resource that attaches to a session), `updated_at` is the time the store was last changed, and archiving the store also sets it, the first time only. A separate field, `archived_at`, holds the time the store was archived, or null if it hasn't been.

His feed should therefore read `archived_at` before it treats a new `updated_at` as an edit. To see archived stores at all, the request needs `include_archived`, which defaults to false:

```http
GET /anthropic/v1/memory_stores?include_archived=true
```

Both fields use the date-time format, for example `2026-03-15T10:00:00Z`.